Sometimes the blinking cursor in a language-practice app never goes away. It happens when a turn fails partway, because the developer clears the cursor only when the finished reply from Claude Managed Agents shows up.

With live previews (incremental assistant text) enabled, a normal turn always runs in this order:

```
session.status_running -> span.model_request_start -> event_start
-> event_delta (any number) -> buffered agent.message -> span.model_request_end
```

A turn that errors or is interrupted can break the sequence: the buffered `agent.message` may never come. The closing `span.model_request_end` is still delivered, which makes it the dependable cleanup point. On seeing that event, the app should close any preview that has not been reconciled with a buffered message and remove the cursor. The partial text left in that preview is not a final reply, since only the buffered event is authoritative.